Progressive display, the on-screen effect of streaming, mitigates the impact of longer processing times in a Claude support chatbot. This bears on model choice. More advanced models may come with higher base latencies, meaning they take longer to process a request, and in some cases streaming makes it possible to use them anyway. The benefit is conditional, holding in some cases and not in every one, so higher base latency is neither an automatic disqualifier nor irrelevant.